**The metadata file of the clinical-trial-protocol skill**

Anthropic's GitHub repository anthropics/healthcare includes a Claude Code skill named clinical-trial-protocol, which generates preliminary clinical trial protocols for medical devices or drugs. The device or drug under study is called the intervention. The skill's initialization step, defined in `references/00-initialize-intervention.md`, collects information about the intervention and writes it to one JSON waypoint file, `waypoints/intervention_metadata.json`. The file is about 1KB, and every later step of the skill uses the metadata in it.

Seven fields describe the intervention. `intervention_id` holds a generated identifier, and `intervention_type` is either "device" or "drug". The other five carry what the user supplied: `intervention_name`, `intervention_description`, `indication` (the indication or intended use), `target_population` and `special_considerations` (if there are any).

Three more fields record when the file was made and where the protocol stands. In a newly created file they take this shape:

```json
{
  "created_date": "YYYY-MM-DD",
  "protocol_status": "initialized",
  "completed_steps": []
}
```

The date is written in YYYY-MM-DD format, the status starts as "initialized", and the array of completed steps starts empty.

A further field, `initial_context`, is conditional. When the user's first prompt contains substantial documentation or detailed information, such as an investigator's brochure or preliminary data, the skill instructs Claude to preserve it in `initial_context` so that later phases have that context. When the user gave only brief answers to the core questions, the instruction is to leave the field out or set it to an empty string.